**Glossary: five names that production workers use on a self-hosted Claude Managed Agents server**

These terms come up when you run your own workers, the processes that execute a session's tools, with one container for each session.

**Environment key (`ANTHROPIC_ENVIRONMENT_KEY`).** The admin CLI command `cma-server-admin bootstrap` prints this credential once, when it creates an environment. The server honors it for every session in that environment. A container that serves a single session needs far less access, so the key stays out of it.

**Work item's secret.** This is the narrower credential: the server accepts it for one session and no other. A per-session container receives it where the environment key would otherwise go.

**`ANTHROPIC_WORK_SECRET_FILE`.** Its value is a path, not the secret. It names the file that stores the work item's secret, and nobody except the container's user may be able to read that file. If your setup follows the self-hosted sandbox pattern that sets `ANTHROPIC_WORK_SECRET`, switch to the file and this variable at that spot.

**`cma-with-repositories`.** This wrapper clones one session's repositories before the worker starts. It ships in the release archive as `image-build/with-repositories.sh`, and a custom image installs it at `/usr/local/bin/cma-with-repositories` as an executable. Its absence is easy to miss. A worker that starts without it still runs the session, with no repository, and your client receives no error.

**`cma-with-egress`.** This second wrapper aims the session's tools at the egress gateway, if your server runs one. Copy `image-build/with-egress.sh` from the archive to `/usr/local/bin/cma-with-egress` and make the copy executable.

Both wrappers go in front of the worker's command, as in `cma-with-egress cma-with-repositories ant beta:worker run ...`, unless the image runs the archive's `kubernetes/sandbox/worker.sh`, which does that already.